**Earliest retirement dates across the Claude Opus line**

*Need a list for our roadmap: active Opus IDs, soonest possible retirement first.*

Six Claude Opus models are Active, that is, fully supported and recommended. Each has a tentative "not sooner than" retirement date, which applies on Anthropic-operated platforms such as the Claude API:

- `claude-opus-4-6`: February 5, 2027
- `claude-opus-4-7`: April 16, 2027
- `claude-opus-4-8`: May 28, 2027
- `claude-opus-5`: July 24, 2027
- `claude-opus-5-5`: September 22, 2027
- `claude-opus-5-6`: December 21, 2027

Treat these as lower bounds on your roadmap, since none of the six has been deprecated. `claude-opus-4-5-20251101` is absent because it is Deprecated. Amazon Bedrock and Claude Models on Google Cloud (Google managed) are partner-operated and can have different dates.